Tomás manages a bicycle repair shop and has uploaded a large stack of component manuals to a Claude project on his Pro plan. He asks about the torque setting for one crankset and notices Claude running a search before it replies. He wonders how Claude copes with so many manuals at once.

His project has switched to retrieval augmented generation (RAG). With RAG enabled, Claude does not load the whole project's content into memory at the same time. It calls a project knowledge search tool, looks through the uploaded documents, and retrieves only the information most relevant to the question. For Tomás, that means pulling the material about the crankset rather than every manual in the shop. This approach is what lets a project hold up to 10x more content. RAG for projects is available on Pro, Max, Ultra, Team, and Enterprise plans.